An engineering lead at a marine insurance firm, Ingrid, wants an assistant that understands her team's terminology. Her first budget draft assumes that a model must be retrained on company material, and retrained again when the firm adds cargo policies.

Prompting Claude is the approach to consider. The Claude documentation used in the July 2, 2024 Claude Cookbook guide on retrieval augmented generation (RAG) gave this as a key advantage of prompting: a model can be adapted to a new domain by providing domain-specific context in the prompt, with no retraining. Ingrid would place the relevant glossary entries and policy wording in the prompt alongside the question. When cargo policies arrive, she changes the context she supplies. If the material sits in an internal knowledge base, RAG lets Claude draw on those documents to answer domain-specific questions.